A budget review is approaching, and a director has to argue for rolling Claude Code out to more teams. She needs concrete ROI figures, a view of spending allocated by team or project, and a list of the groups and people who benefit most. Productivity trends for individuals and teams, plus an executive dashboard on development velocity, would round out the case. All of these are common uses of the Claude Code Analytics API, whose daily records include sessions, lines of code added and removed, commits, pull requests and estimated cost per model.